Each model reply in Arjun's order-status agent starts quickly, yet customers still wait noticeably for an answer. His logs show five Claude API calls per question, with a database lookup between them.

The number of calls is part of the delay. Time to first token (TTFT) is how long it takes to see any response from the model, and an agent pays it on every call. This is the calls × TTFT term of agent latency: five calls cost five TTFTs, plus the tool waits in between.

The Claude Cookbook groups the remedies under agent loop efficiency, which aims to make fewer calls and to parallelize the calls that need to stay. Its levers are making fewer round trips, handing independent work to subagents, and compacting long conversations in the background so no turn waits. Arjun can begin by checking which of his five calls are needed and which are independent.